Knowing where to start reviewing a draft prototype is easier when Claude Cowork has marked its own uncertain spots, and it can be asked to do so by including "flag anything you're not confident about" in the prompt. Getting the structure and voice you want takes a different step: place an example worth matching in the folder Cowork is pointed at, known as the working folder, and Cowork follows that example.